**When Claude reviews its finished answer and one statement has no backing in my files, what should happen to it? Soften the wording?**

The statement should be retracted. In this verification pattern, Claude first generates its response and afterward goes through it claim by claim, looking for a supporting quote for each one. A claim with a quote stays. A claim for which Claude can't find a quote must be withdrawn, so put that rule in the prompt:

```text
After writing the summary, find a supporting quote in the documents for each claim. If you can't find a quote for a claim, retract it.
```

The check targets hallucinations, which are statements that are factually incorrect or inconsistent with the context. It reduces them significantly but not completely, so critical information still calls for your own validation.